Viewers of a cooking school's embedded Zoom webinars keep asking why the message box works in some classes and not others. Leila, who maintains the page, wants to read the current rule about who may write to whom.

Chat permissions differ in Zoom webinars. In the Zoom Meeting SDK, the chat client reports the current chat privilege as a number, which the Zoom plugin's Meeting SDK webinars reference (anthropics/knowledge-work-plugins) explains like this:

```javascript
const chatClient = client.getChatClient();
const privilege = chatClient.getPrivilege();

// privilege values:
// 1 = No one
// 2 = Host and panelists only
// 3 = Everyone publicly
// 4 = Everyone publicly and privately
```

A value of 1 means chat with no one, 2 restricts it to the host and panelists, 3 opens public chat with everyone, and 4 allows everyone both publicly and privately. Leila reads `privilege` and explains the active rule to viewers.